**`recommended_model`: a hint tied to `fallbacks`**

`recommended_model` is a field of `stop_details` that names a model to consider after a Claude API refusal (a 200 response with `stop_reason: "refusal"`). It belongs to the beta refusal details on `beta/messages`, and it is present only on requests that set `fallbacks`. A refusal of any other request leaves it out. The value is a hint and nothing stronger: the request as written might not be valid for the model it names.